`prompts/00b-judge-setup.md` is the prompt that the Claude Code Migration Kit's `code-migration` skill has Claude run when a project's existing test suite imports internals. It is used to build and validate a portable parity harness, which serves as the judge: the check that runs against both old and new code through the public surface. The harness is validated against the original code and also against deliberately broken code. Claude then stops at the prompt's gate.